Output coming back from `/v1/messages` shows that a request was processed. It does not show that the request fell under HIPAA readiness. The distinction matters whenever Claude is clicking links or reading pages in an application-run browser: the API lets those requests through, yet the feature behind them is not HIPAA eligible and sits outside HIPAA readiness. That feature is the browser use tool on Claude Platform.